Rakuten redesigned its development workflows around the capabilities of Claude Code, Anthropic's AI coding tool, instead of retrofitting existing processes with AI. Anthropic's case study on the company says Rakuten's engineers use Claude Code throughout the development lifecycle: writing unit tests, mocking APIs, building components, fixing bugs and generating documentation. New team members use Claude to understand complex codebases and architectural decisions.